**What the Admin API release for the ant CLI and SDKs left out**

The Admin API's beta arrival in the ant CLI and Anthropic's SDKs on Aug 26, 2026 did not include everything. Usage and cost reports were excluded, along with the Claude Enterprise user-management and analytics endpoints. Anthropic said that these "remain curl-only for now", so at the time of the announcement they could not be reached through the CLI or the SDKs.